SEP-1024 (created 2025-07-22) makes consent dialogs mandatory for Model Context Protocol (MCP) clients with one-click local server configuration, and explains the decision as a balance between security and usability. The proposal acknowledges that an explicit dialog adds friction to the MCP server configuration process. In return, the dialog prevents potential breaches caused by silent command execution, meaning embedded commands that a client runs without the user's review or consent.